Hana's hook scripts in Claude Code contain a hard-coded path to her game studio's repository, and they break on every coworker's machine. Separately, when something odd happens, she comments out each hook by hand to see whether one of them is the cause.

Claude Code has a feature for each workaround. Hooks are commands that Claude Code runs on events, and version 1.0.58 (July 23, 2025) added the `CLAUDE_PROJECT_DIR` environment variable for those hook commands. Hana can refer to that variable for the project directory instead of typing her own path. Version 1.0.68 (August 4, 2025) added the `disableAllHooks` setting, a single setting for turning hooks off, which replaces the manual commenting.

The variable requires 1.0.58 or later, and the setting requires 1.0.68 or later; `claude --version` shows what is installed.